A marathon-training app is moving its Claude calls into the company's Google Cloud project. Its coaching chat backend is TypeScript, a nightly Python job writes weekly run recaps, and the build files for both need the right dependency before any code changes.

The target is Claude Models on Google Cloud (Anthropic managed), the Claude API run by Anthropic with access and billing handled by Google Cloud. Its SDK client, `AnthropicGoogleCloud`, is in beta; it resolves Google credentials and builds the base URL from the project, location, and workspace ID. The two languages deliver it differently. In TypeScript it comes from the `@anthropic-ai/google-cloud-sdk` package:

```bash
npm install @anthropic-ai/google-cloud-sdk
```

In Python it comes from the `anthropic` package with the `google_cloud` extra, spelled with an underscore:

```bash
pip install -U "anthropic[google_cloud]"
```